`zoom-apps-sdk` is the primary skill for building custom meeting layouts in the Immersive Experiences guide of the Zoom plugin for Claude, and it is the skill that covers the Layers API. The guide pairs it with the `oauth` skill for authentication. In the guide's skill chain, which shows how the skills connect, `zoom-apps-sdk` links to `oauth` for authorization and also to `zoom-rest-api`, which is marked optional and is used for meeting management.